**Creating a Skill with a gcloud access token**

In this Skill upload, the bearer token comes from the output of a `gcloud` command, and both `$ANTHROPIC_GOOGLE_CLOUD_PROJECT` and `$ANTHROPIC_GOOGLE_CLOUD_WORKSPACE_ID` are written into the URL. The Skill's files are sent as multipart form-data through `-F 'files[]=@/path/to/file'`. That combination is the form Claude's Create Skill request takes on Google Cloud (Anthropic managed):

```bash
curl https://claude.googleapis.com/v1/projects/$ANTHROPIC_GOOGLE_CLOUD_PROJECT/locations/global/workspaces/$ANTHROPIC_GOOGLE_CLOUD_WORKSPACE_ID/invoke/v1/skills \
    -H 'Content-Type: multipart/form-data' \
    -H 'anthropic-version: 2026-10-21' \
    -H "Authorization: Bearer $(gcloud auth application-default print-access-token)" \
    -F 'files[]=@/path/to/file'
```